Markifact's Pinterest Ads MCP is the component that the Pinterest Ads by Markifact plugin uses to work with Pinterest Ads in Claude. The plugin's Claude marketplace listing says the MCP manages four things: budgets, keywords, audiences and promotions. It also pulls reports. Changes are not applied on their own, since the listing states that every one of them waits for the user's approval.